Last quarter a vice president sent out a deck in which the market size on slide 4 differed from the one on slide 11, and a competitor's name was misspelled. She wants to know whether an automated template fill looks for errors of that kind.

Both are covered by the pitch-deck skill in Anthropic's anthropics/financial-services repository, which populates investment banking PowerPoint templates. The Data Accuracy part of its Final Quality Checklist has Claude verify five things before delivery:

1. All figures match the original source documents.
2. Calculated values are verified against the formulas in `calculation-standards.md`, a reference file of financial formulas such as CAGR and consensus.
3. Years and time periods are correct.
4. Company and competitor names are spelled correctly.
5. The same figures are identical across all slides where they appear.

The last two items address her errors directly. The repository leaves users responsible for verifying outputs.